**Opening a URL from Zoom Virtual Agent: the deprecated pattern and the preferred ones**

The virtual-agent skill of the partner-built Zoom plugin for Claude, published in `anthropics/knowledge-work-plugins`, compares ways of launching a URL in a Zoom Virtual Agent integration. Its "Versioning and Drift" reference names one deprecated pattern and three preferred ones.

| Pattern | Form it takes | Status according to the skill |
|---|---|---|
| `openURL` command | JSON payload | Marked deprecated in 2024 sample code comments |
| Anchor link with `target="_blank"` | DOM anchor link | Preferred |
| `window.open()` | Call in a JavaScript context | Preferred |
| Native URL interception | Done in WebView delegates | Preferred |

The three preferred patterns work at different layers. The anchor link is part of the page's DOM, the `window.open()` call is made from JavaScript, and the interception happens on the native side, in the delegates of the WebView. The reference lists all three as preferred without ranking them.

The deprecation of the `openURL` payload comes with a stated origin and date: it is the sample code's own comments, from 2024, that mark it as deprecated.

For legacy material more generally, the skill's stability strategy sets a condition. A fallback path for legacy keys should be kept only where backward compatibility is required. A team moving to the preferred URL launch patterns can put that test to any legacy key still handled in its code: if backward compatibility is not required there, the skill does not recommend keeping the fallback.